**I'm new to Anthropic's long-horizon coding agent demo and writing my first build plan. Does the agent just build everything at once, or is there an order I should be planning around?**

There is an order. According to prompts/BUILD_PLAN_TEMPLATE.md in the archived riv2025-long-horizon-coding-agent-demo repository, the agent builds applications in phases. Phase 1 produces shared types and a frontend scaffold. Phase 2a writes the CDK infrastructure (the code defining AWS resources) with stub Lambda handlers. Phase 2b implements the full handlers after the CI/CD deployment. Phase 3 connects the frontend to the live API, and Phase 4 covers UI polish and tests. The template states, "Your implementation notes should align with this phased approach," so write your `<key_implementation_notes>` section with that sequence in mind.